Every night, Fatima's audit job logs "403 Forbidden" when it looks up a Slack channel, and the status number alone doesn't tell her which problem she has.

On the Claude API's beta Get Slack Channel endpoint for Claude Tag (`GET /v1/organizations/claude_tag/slack_channels/{id}`), four different errors share HTTP status 403. They are distinguished by the value of `error.details.error_code` in the response body:

- `api_key_scope_missing`
- `claude_tag_writes_not_enabled`
- `compliance_configuration_restricted`
- `organization_level_scoped_api_key_required`

Fatima should have the job parse the body and log that code next to the status. Her handler still needs a fallback branch, since this endpoint, like any method, can also return the general Claude API HTTP errors. A request with `include_inherited=true` can additionally fail with 503 when a settings level could not be read.